**Q: Claude Code isn't picking up my plugin's commands automatically. I put `commands/` inside `.claude-plugin/`, and I suspect it should be one level up. Is that it?**

Your suspicion is right. Component directories belong at the plugin root, not inside `.claude-plugin/`. It is the first thing to confirm when auto-discovery fails, according to the plugin-structure skill in Anthropic's plugin-dev plugin. Auto-discovery is how Claude Code finds and loads components, for example by scanning `commands/` for `.md` files.

If moving the folder isn't enough, the skill lists three more checks. Make sure file names follow conventions, meaning kebab-case (lowercase with hyphens) and correct extensions. Verify that any custom paths in the manifest are correct. Restart Claude Code to reload the plugin configuration.